Scheduled tasks mostly keep running with no changes after a Claude Enterprise organization moves to unified Claude, the combined chat and Cowork experience. The exception covers scheduled tasks that use files or tools on the user's computer. Those need that computer to be on and the Claude desktop app to be open.